Steps 1 and 3 of "Your own server certificate", a certificate option for a Claude Enterprise MCP tunnel, create a certificate authority (CA) and add it to the tunnel. Skip both if you already created a CA for this option and it's active on the tunnel, and work from its `ca.crt`. The reason is capacity: the tunnel has two places for CAs, and a new CA takes one of them.